**Q: My wrapper hides response headers. If I make Claude fail on a stale thinking block, what does the error tell me?**

Send the beta header `thinking-binding-controls-2026-08-01` and set `thinking.block_binding.prefix_mismatch_behavior` to `"error"`. On a preserved-thinking model such as Claude Fable 5.2, a thinking block whose earlier conversation changed then returns a 400 like this:

```text
messages.7.content.0: Invalid `signature` in `thinking` block. The block is bound to a different conversation. Remove the block, or set `thinking.block_binding.prefix_mismatch_behavior` to "drop_block". Content that preceded this block when it was created is missing from this request, starting at `messages.2`.
```

The leading path identifies the failing block. The closing sentence usually names the first changed path, here `messages.2`. That sentence varies with the kind of edit and is sometimes absent, so don't require it when parsing.